Grace is a finance partner for an engineering department that uses Claude Code on Google Cloud. She wants a ceiling on the whole company's monthly cost, a tighter weekly ceiling for the intern group, and a daily ceiling for one heavy user. She asks whether limits can be cut that finely.

The Claude apps gateway supports each period and each level she named. Anthropic introduced the gateway on June 29, 2026 as a self-hosted control plane for Claude Code on Amazon Bedrock and Google Cloud, and spend caps are one of the things it handles. It allows daily, weekly, and monthly spend limits. Those limits can be applied per organization, group, or user. The gateway also provides per-user cost attribution, so Grace's department can see how spend breaks down by developer.